A beekeeping assistant lets users send three large hive photos per turn. No turn ever adds more than three, yet the seventh turn fails with an `invalid_request_error` about "many-image requests".

The Claude API applies a stricter per-image dimension limit once a request contains more than 20 images, and the count includes every `image` block in the request. Photos from earlier turns that are resent with the history count, so seven turns of three make 21. Images nested in `tool_result` content, such as screenshots returned to the computer use tool, count as well. On Amazon Bedrock and Claude Models on Google Cloud (Google managed), document blocks such as PDFs are added to the tally, so an attached hive-care PDF brings the threshold closer there.

The developer should count blocks across the whole request, then either keep both dimensions of each image at 3,000 px or less or stay at 20 or fewer image and document blocks.